**Q: My HTTP wrapper puts `managed-agents-2026-04-01` on all agent-related Claude API calls. For `/v1/memory_stores` I added `agent-memory-2026-07-22` alongside it, and now I get a 400. I thought betas stack?**

Endpoint-specific beta headers can't always be combined, and this pair is such a case. On the Claude API's memory store endpoints, `agent-memory-2026-07-22` takes the place of `managed-agents-2026-04-01`. A request carrying both is rejected with a `400` error. Have your wrapper drop the Managed Agents value for `/v1/memory_stores` and its sub-resources, and send only this:

```http
anthropic-beta: agent-memory-2026-07-22
```

Keep `managed-agents-2026-04-01` for `/v1/agents`, `/v1/sessions` and `/v1/environments`. The Claude SDK avoids this conflict by choosing the correct header per endpoint.